**Which of my Claude API jobs should move to the Batch API?** *I run a live support chat, a weekly report generator and a backlog of product descriptions that need rewriting.*

Sort them with one question: is a person waiting for the response? The weekly reports and the description backlog have nobody waiting, so both belong on the Batch API. Batch processing counts as a free win in Claude API cost optimization, meaning that it lowers what you pay without lowering output quality. The price is time, because batching adds latency.

That added latency rules out the support chat. Whenever a user is waiting for the answer, the Batch API is the wrong choice, so cut the chat's spend with other levers, such as prompt caching.